A developer building a travel-planning assistant already has a tuned hotel-search agent. She also wants the main agent to create one-off helpers for odd jobs, such as comparing train routes. She wonders whether she must pick one style.

Multiagent orchestration in Claude Managed Agents (beta, header `managed-agents-2026-04-01`) supports both. Each subagent, which is an agent the main agent delegates to directly, and each agent in a workflow run, which is a background program running many agents, belongs to one of two kinds. A predefined agent was created earlier and is listed in the `multiagent` block. An inline agent is unsaved and gets defined when work is handed out.

Both kinds work under `subagents` and under `workflows`. She lists the hotel agent in `subagents.predefined_agents` and leaves `inline_agents` on, its default. These settings belong to the `multiagent_20261001` type, which Amazon Bedrock does not offer.